While tidying the Model Context Protocol (MCP) schema, Ines notices that several "one of these message kinds" definitions still list outgoing types. She drafts a patch to trim them.

SEP-2577 (created 2026-04-14, Final), which deprecates Roots, Sampling and Logging, rules that patch out. Four union types reference deprecated types and MUST NOT be modified during the deprecation period:

- `ClientNotification`, which includes `RootsListChangedNotification`
- `ClientResult`, which includes `CreateMessageResult` and `ListRootsResult`
- `ServerRequest`, which includes `CreateMessageRequest` and `ListRootsRequest`
- `ServerNotification`, which includes `LoggingMessageNotification`

These unions will be updated when the deprecated types are removed. Leaving them intact fits the proposal's commitment that wire-level behavior is unchanged and existing implementations do not break. Ines drops the patch. For anything changed after finalization, she relies on the current MCP specification and its changelog.